**Existing files are safe from drag and drop in Cowork**

Nothing gets overwritten when you drop a file with a duplicate name into a Cowork project. The existing file in the project's first folder is left alone, and the incoming copy is saved with a number added to its name. For `notes.txt`, the copy becomes `notes (1).txt`. Once the name and all numbered variants through `notes (19).txt` exist, Cowork doesn't copy the file at all.